# Review comments on a team's Claude Code onboarding note

A teammate drafted tips about Claude Code permission modes, which control what Claude does without asking. Four lines need correcting.

> "`acceptEdits` only covers Bash, so PowerShell writes always prompt."

With the PowerShell tool enabled, `acceptEdits` auto-approves `Set-Content`, `Add-Content`, `Clear-Content`, and `Remove-Item`, aliases in common use included. The paths must be inside the working directory or `additionalDirectories`, protected-path rules still apply, and `Remove-Item` goes through a check of its own.

> "This runs silently in `acceptEdits`: `Set-Content .\notes.txt "It's done"`."

It prompts. The content is a positional argument containing a quote character, the apostrophe. Its quoted and unquoted readings differ, so Claude Code can't validate it statically, even for an in-scope file. A named parameter fixes it:

```powershell
Set-Content .\notes.txt -Value "It's done"
```

> "To get out of plan mode, just hit `Shift+Tab`."

That holds only while no approval prompt is open. At the prompt that presents the plan, `Shift+Tab` approves it. The note should tell readers to press `Esc` before `Shift+Tab` in that situation.

> "Enable the sandbox's auto-allow mode and plan mode stops asking about shell commands."

Auto-allow doesn't do that when auto mode is unavailable or `useAutoModeDuringPlan` is off. In those sessions, shell commands outside the built-in read-only set prompt for approval whether or not auto-allow is enabled. The exception is an interactive terminal session with bypass permissions available.